**DirectoryAdded and the sandbox**

`DirectoryAdded` is the Claude Code hook event that follows a mid-session directory add through `/add-dir` or the SDK `register_repo_root` control request. Claude Code refreshes its sandbox and permission state first and fires the event afterward. As a result, sandboxed tools already see the new directory by the time your hook runs. The hook commands themselves are outside that protection: they run unsandboxed.